Uploads of Zoom cloud recordings can be handled as queued jobs, and the Zoom plugin's Recording Download Pipeline guide shows how. Each job's data holds a recording `file`, a `meetingUuid` and a `topic`. The queue's `process` handler reads those three values from `job.data` and calls `downloadWithRetry`, which performs the S3 upload with retries. Redis backs the queue, with its address read from the `REDIS_URL` environment variable when set:

```javascript
new Queue('recording-uploads', process.env.REDIS_URL || 'redis://YOUR_REDIS_HOST:6379');
```

The `Queue` constructor here is the one exported by the `bull` package.